**Can one Go call to Claude give me both the typed message and the underlying `*http.Response`?**

It can, with the request option `option.WithResponseInto()` from the Anthropic Go SDK. Declare a `*http.Response` variable, pass its address as an option on the call, and read from it afterward. The typed message still comes back as the normal return value.

```go
var response *http.Response
message, err := client.Messages.New(
	context.TODO(),
	anthropic.MessageNewParams{
		MaxTokens: 1024,
		Messages: []anthropic.MessageParam{
			anthropic.NewUserMessage(anthropic.NewTextBlock("Explain goroutines briefly.")),
		},
		Model: anthropic.ModelClaudeOpus5_6,
	},
	option.WithResponseInto(&response),
)
if err != nil {
	panic(err)
}
fmt.Printf("%+v\n", message.Content)
fmt.Println(response.StatusCode, response.Header)
```

The `&` matters: the option receives `&response`, the address of the pointer variable. Raw access like this suits checks on status codes, response headers or other HTTP details.